# Troubleshooting: PR Steward is idle, or its push wasn't reviewed

PR Steward is the Claude Code feature that pushes commits to GitHub pull requests to address feedback and attempt fixes for failing checks and merge conflicts. Usage credits pay for it. Match what you see to an entry below.

**The Claude Ship page shows "Steward cannot start on pull requests."**
No usage credits are left to spend, so PR Steward doesn't start. Add usage credits, or raise the limit on the **Usage** page in your organization settings.

**PR Steward went quiet on a pull request it was working on.**
Look for its comment on that pull request, because it posts one on reaching a spend limit. If the cause is PR Steward's monthly limit or the organization's usage-credit limit, it's paused. It resumes at the next push or comment once usage credits can pay again.

**One repository gets no new PR Steward starts.**
The repository may have reached its own monthly spend limit, at which PR Steward doesn't start on more pull requests there. Raise the limit in the repository's **Edit** dialog, or wait for the month's spend to reset. A paused PR Steward then picks up at the next push or comment. In a self-hosted environment it stops at this limit instead, and a person with write access must start it again.

**Work continues although the repository's monthly limit was reached.**
One cause is promotional credits, since work that they cover carries on past that limit.

**A check run is titled "Code review skipped: PR Steward's own push."**
The **Skip reviews of Steward's own pushes** switch is on, and Code Review passed over that push. Comment `@claude review` to have the skipped commits reviewed.